**Why an MCP server can't reuse the client's credentials at another service**

A Model Context Protocol (MCP) server that needs access to a third-party service has to get that authorization from the user directly. The 2026-07-28 MCP specification makes this a MUST, with the interaction taking place outside the MCP protocol and without the MCP client's involvement, and URL mode elicitation is how the user is sent to it. The shortcut of presenting the MCP client's own credentials to the third-party service is something a server MUST NOT do. That forbidden practice is called token passthrough.